**Decision guide: matching a Zoom Video SDK symptom to the first check**

This guide follows the advice of the forum-questions reference for the Video SDK in the Zoom plugin, a partner-built Claude plugin in Anthropic's knowledge-work-plugins repository. Each entry pairs a reported problem with the check or question to try first.

**The join fails.** Look at the signature, which the reference treats as a common failure point. Confirm whether it has expired, and confirm whether clock skew is involved.

**The code fetches the media stream early.** Check where `client.getMediaStream()` is called. It is valid only after `await client.join(...)`, and `stream.startVideo()` or `stream.startAudio()` then run on the stream it returned.

**Remote video is missing, or the developer asks how to show self-view or peer video.** Steer toward rendering driven by events, with listeners for `user-added`, `peer-video-state-change` and similar events. On Web, where they are supported, `attachVideo()` and `detachVideo()` are the preferred calls.

**The app uses the UI Toolkit.** Typical requests are getting errors or logs out of the Toolkit, taking images or snapshots, and detecting screen sharing. Establish the UI Toolkit version and the SDK version, then explain which surfaces the Toolkit abstracts and which need the underlying SDK APIs.

**The app is on React Native or Flutter.** Expect trouble with camera or mic permissions, native builds, background and foreground behavior, or audio routing and device disconnects. Request the platform version, the SDK wrapper version, minimal reproduction steps and logs.